The delegation model is the way of working that every Claude Cowork launch message should reinforce. Under it, users describe a task, provide context and tools, define what good looks like, and come back to finished work. Claude Cowork operates on a user's files, tools and browser and produces deliverables, not just answers. Since that experience differs from asking Claude questions, an organization's communications should set the expectation clearly. Work on local files, desktop applications or the browser requires the Claude Desktop app.